# Worked example: reviewing an EFS rollout plan on Claude Platform on AWS

A software company runs its product on Claude Platform on AWS and intends to offer Enterprise Frontier Safeguards (EFS) to its customers. The project lead drafts this plan:

1. Create a few user profiles to try onboarding, then decide whether one profile should cover the whole application.
2. Tell the first customer to create its own bucket and key now, to save time.
3. Have an admin accept the EFS terms.
4. Begin the rest of the setup the same afternoon.

The review finds three problems.

**Item 1 comes too early.** Using one user profile for an entire application is something to raise with the Anthropic account team while no profiles exist yet. Since the team is considering that design, it should ask first.

**Item 2 has the same flaw.** The steps for a customer's own bucket and key come from the account team, and the company should get them before the customer creates anything.

**Item 4 skips a step.** Setup opens with two actions: an admin accepts the terms, and the company then asks its account team for the remaining steps. Those steps wait for the team's confirmation that the organization can offer EFS to customers.

The revised plan:

1. An admin accepts the terms.
2. The lead asks the account team for the remaining setup steps, and raises the single-profile design and the customer's bucket and key.
3. After confirmation, the company starts the remaining setup.

Every correction here also holds on Claude Models on Google Cloud (Anthropic managed).